**Design note: a table for mirrored Compliance API local sessions**

*Context.* A service copies local session metadata (Claude Enterprise conversations that run on users' machines; some product coverage is in beta) from the Compliance API into a database. This note records the column choices.

**Primary key: `id`, stored as text.** The format might change without notice, so the column has no pattern check and nothing is derived from the string. A key containing `created_at` was rejected. That UTC timestamp is the earliest *retained* Claude API call, and it advances as old calls expire, so the same session would be inserted twice. Writes are upserts on `id`. A session stops being returned when all of its calls have aged out.

**User join: `user.id`.** It is always populated, even after the account is deleted. The email column is nullable because `user.email_address` turns `null` for deleted accounts and for users who have left the organizations the key can read.

**`workspace_id`: nullable.** Sessions with no associated workspace report `null`.

**One row means one client session ID.** Rows are not people or tasks. A user who clears context or opens a new conversation generates another row.

**Claude Science counts need care.** The list can hold separate sessions for the app's background work, such as naming a conversation. Newer app versions add the reviewer and delegation tracks to that group, while older versions place some of that work in the conversation's own transcript as extra messages. A conversation spanning some app updates shows up as two sessions. All of this is expected, so the loader raises no alert for it.

**Product column: raw `product_surface`.** A plain `office_agents` value is reported as "app not recorded." It could be Claude for Microsoft 365 or a Google add-in, and the response offers nothing else to tell them apart.